With Web Search enabled in the Claude app, Claude researches current information from multiple sources instead of relying on older training data. For trip planning, this matters most for costs, seasonal weather, recent reviews and travel advisories. The feature is turned on with a toggle in the chat bar. People who have the new Claude experience will not find that toggle, because Claude there searches the web when it helps.